**Finding the address a connector should really use**

Andre inherited an MCP server for a travel agency and does not know how its domain is wired. Claude shows "Authorization with the MCP server failed," and he suspects the address he was given just forwards somewhere else.

One command tests that. Andre runs it with his own host and path:

```bash
curl -sI https://your-server.example.com/your-mcp-path
```

He reads the response status and the `Location` header. A `3xx` status that points at a different host means the registered URL redirects, and Claude drops the `Authorization` header on such a redirect. The target shown in `Location` is the URL to register for the Claude connector, because the registered URL must be the one the server actually listens on.

Common culprits are apex-to-`www.` canonicalization, geographic or region routing, and redirects from a vanity domain to a CDN.